An overly broad description can let one newcomer capture queries that other Skills used to handle for Claude. The damage then falls on the Skills that were already deployed. Among the dimensions an enterprise evaluates for Agent Skills before deployment, the one built to catch this effect is coexistence, which asks whether adding a Skill makes other Skills perform worse.